**I'm moving our runners off the git proxy and would like credentials back in the global git config. Does the order matter?**

It does. Stop the Claude Code self-hosted runners before touching the config. A runner that was started with `--use-anthropic-git-proxy`, the flag for the Anthropic git proxy, rewrites the global git config ahead of every session, so your edits would be overwritten while it's still running. With the runners stopped, delete the `$XDG_CONFIG_HOME/git` directory, which is `~/.config/git` by default. Then put your own file in place of `~/.gitconfig`, or in place of the file named by `GIT_CONFIG_GLOBAL`. These steps apply to self-hosted environments, in public beta on Team and Enterprise plans.